Claude's voice mode, the feature for spoken conversations with Claude, is in beta and is available on all five plans: Free, Pro, Max, Team, and Enterprise. It runs in three places, which are Claude Mobile (iOS and Android), Claude Desktop, and the web. Although all three support it, voice mode is built to work best from a phone.